`/pre-meeting`, a skill in Anthropic's Claude for Financial Advisors plugin, tells Claude to ask before the first save to the portfolio analytics platform (for example BlackRock Advisor Center) and to save only with the advisor's agreement. The plugin has no tool that deletes a saved portfolio, so whatever is saved stays in the advisor's library. The question comes once per conversation, not once per save. After the advisor has agreed, every later save in that conversation goes ahead without a new request, and the closing chat message still names each one.